**Assembling a previewed `agent.message`**

To build up an `agent.message` while a Managed Agents session (Claude API, beta) previews it, a client keeps a content array and applies one rule per fragment. If the fragment's optional `index` has not been seen yet, its `content` goes in as that entry. If the entry exists already, the `content` is appended to it. Each `content` is a text block in the shape that the finished `agent.message` uses. Fragments arrive in the `delta` field of `event_delta` events, with `type: "content_delta"`.